**Approval needed status for Claude Tag credentials**

**Approval needed** marks a credential that a teammate submitted through a setup link and that is still waiting for an admin. It appears in admin settings on the **Requests** tab of **Notifications** or **Home** (https://claude.ai/admin-settings/notifications?tab=requests). The admin clicks **Review** and then **Approve** to accept it. This status is worth checking when Claude reports that it can't use a custom connector's credential in Claude Tag.